**Same agent, no permission config, yet some tool calls go straight through, some pause, and one got refused. Why the mix? This is Claude Managed Agents on Amazon Bedrock.**

That pattern matches the `auto` permission policy. A permission policy governs whether a tool call needs your approval. On Amazon Bedrock (beta), if a toolset's `default_config` sets none, the agent toolset (the built-in tools) and MCP toolsets get `auto`. Under it, a call has three possible results: it runs without your approval, it waits for your approval, or it's denied.

There's a fallback. Where `auto` isn't available, those toolsets default to `always_ask`, and every call waits for you. The field is `defaultConfig` in Java and PHP and `DefaultConfig` in C# and Go.